# How Cowork runs on Linux

Cowork is the part of the Claude desktop app meant for longer agentic work. In the Linux app, which is in beta, Cowork's tasks run inside a virtual machine that the desktop app hosts with QEMU and KVM. That arrangement creates requirements at three layers of the machine.

The lowest layer is firmware. Hardware virtualization has to be turned on in the firmware settings, and without it Cowork reports "Cowork requires hardware virtualization (KVM)".

Above that sit the QEMU and UEFI firmware packages, which differ by processor architecture:

| Architecture | Packages |
|---|---|
| x86_64 | `qemu-system-x86`, `ovmf`, `virtiofsd` |
| arm64 | `qemu-system-arm`, `qemu-efi-aarch64`, `virtiofsd` |

Ubuntu 22.04 is an exception, because it has no `virtiofsd` package. The desktop app uses a bundled copy on that release.

The third layer is device access. Cowork needs two devices, `/dev/kvm` and `/dev/vhost-vsock`. Some desktop environments give the logged-in user access to `/dev/kvm` without any group membership, which can make the setup look finished. Only members of the `kvm` group can open `/dev/vhost-vsock`, however, so joining the group is necessary even where `/dev/kvm` already works:

```bash
sudo usermod -aG kvm $USER
```

Timing matters for these changes. The app examines Cowork's requirements once, at launch. After installing packages, restart the app. After joining the `kvm` group, log out and back in.